A C# program on version 13 of the `Anthropic` package for the Claude API authenticates each client with a single credential, because API keys and authentication tokens now share the `Authorization` header. Setting a second one throws an `ArgumentException`, as `new() { ApiKey = apiKey, AuthToken = token }` does. Choose one property: `ApiKey` for an API key, `AuthToken` for an authentication token, or `ClientOptions.Credentials`.